**Q: Enterprise customer, Claude API. Stuck with credit cards, or are there alternatives?**

There are alternatives. Enterprise customers of the Claude API can arrange invoicing, and they can arrange other payment methods as well. Major credit cards are the accepted method for standard accounts, which manage them on the Billing page of the Claude Console. All payments for the Claude API are in USD, and billing is based on actual monthly usage. To discuss enterprise pricing options such as custom terms or volume discounts, email sales@anthropic.com or contact sales from the Claude Console.